**Decision guide: acting on a Safety Notice**

Under Enterprise Frontier Safeguards (beta) on Claude Platform, Anthropic sends Safety Cases that ask your team to investigate messages, and it can also send Safety Notices. A Safety Notice concerns one or more Safety Cases or your whole organization. When written as a file, it lands in your Case bucket at the Amazon S3 path `review-notices/<id>.json` and never changes afterward. Some notices are not written as files at all, but the Safety Cases API lists every one.

```json
{
  "schema_version": 1,
  "id": "rvn_01Jt5Yw2MnQx8VbK4zRcHd6F",
  "case_ids": ["rvc_01Hq3Zt8KpWv5NcR2yLbXs7D"],
  "kind": { "type": "response_requested" },
  "created_at": "2026-11-27T18:00:00Z",
  "message": "Anthropic has found no valid response to the Case in case_ids. Review the Case and write your response file before the time in respond_by. If you wrote a valid response file in the last hour, ignore this notice.",
  "respond_by": "2026-11-30T18:42:07Z"
}
```

**What is it about?** Read `case_ids`. Listed IDs name Safety Cases, and an empty list means the organization as a whole. The `rvn_` value in `id` names the file.

**What kind is it?** `kind.type` is `response_requested`, `warning`, or `question`, and `message` carries up to 2,000 characters of text that never quotes a Transcript.

- For `response_requested`, write the response file, which reports that your team investigated and what it found. It goes at `review-responses/<case_id>.json`, or `<organization ID>/review-responses/<case_id>.json` in Google Cloud Storage, named with the Safety Case's `rvc_` ID to match its `case_id` field. This file is the way to respond without the Safety Cases API.
- For `question`, contact your Anthropic account team.

**When is it due?** `respond_by` gives the time by which Anthropic asks for an answer, or `null`. It never lengthens the 7 calendar days allowed for responding to a Safety Case.